**The publish-automation skill in Workflow Builder for GoHighLevel only turns workflows on, doesn't it? I'd need something else to stop one.**

It works in both directions. According to the listing for the Workflow Builder for GoHighLevel plugin in the Claude marketplace, publish-automation puts a GoHighLevel workflow live or takes it off. It does so after a last check and a separate yes from the user. The skill's description says to use it when someone says publish, activate, turn on, launch or go live with an automation or workflow, and it also names pausing. Because the plugin saves new workflows as drafts, this skill handles the step from draft to live.